A genealogy research service stores each notice from Anthropic in a table with two identifier columns, one copied from a request header and one from the JSON body. The developer assumed they were different things and is puzzled that they match in every row.

They match by design. In a Claude Managed Agents webhook, the top-level `id` in the payload is the same value as the `webhook-id` header, for example `whe_9d5c1f7e...`. One column is enough.

With the Python SDK, the value is available as `event.id` once the delivery is verified:

```python
event = client.beta.webhooks.unwrap(
    request.get_data(as_text=True),
    headers=dict(request.headers),
)
save_event(event.id)  # equals the webhook-id header
```

`save_event` is the service's own function. The headers still have to reach `unwrap()` untouched, since every delivery carries `webhook-id`, `webhook-timestamp` and `webhook-signature`. The shared value identifies the event and not a single delivery attempt, so every retry of that event repeats it.